An industry analyst compiling executive comments on AI coding tools wants an on-the-record statement about debugging, with a name and title attached. Garrett Serviss, VP of Marketing at bolt.new, gave one in Anthropic's February 9, 2026 article on customers who tested Claude Opus 4.6 before launch. "Opus 4.6 diagnosed bugs on the first try that we'd failed to fix across five-plus attempts with previous models. The jump in reasoning depth is real," he said. The claim is bolt.new's, drawn from its early access period. In one case from that testing, Claude Opus 4.6 diagnosed a waterfall graph bug on the first try, finding eight parallel HubSpot API searches and queries that skipped rate-limit protection.